**Eager for the eligibility list? Learn traffic separation first**

Rushing to obtain Anthropic's eligibility list carries a risk on Claude Platform. The step that releases the list to your company can, if taken too soon, extend zero data retention (ZDR) to customers of yours who don't qualify. Study how eligible traffic is separated before taking it. An admin of the organization that creates your user profiles then goes to **Programs** in the Verification Portal and accepts the **Platform Zero Data Retention terms**.